**Decision guide: which CA should a second cluster use for a Claude Enterprise MCP tunnel?**

You already run a Claude Enterprise MCP tunnel on one cluster and are about to deploy the Helm chart for the same tunnel on another. Before you deploy, decide where the certificate authority (CA) for each cluster comes from. The deciding constraint is that no tunnel can hold more than two CAs.

*Option A: each cluster uses a setup token.* An install made with a setup token contributes a CA to the tunnel. With two clusters installed this way, the arithmetic is one plus one, and the tunnel is at its maximum. The cost arrives when you want to replace a CA, because no slot is free for the new one.

*Option B: the clusters share your own CA.* You supply a CA of your own and use that same CA in each cluster. The tunnel then carries a single CA for those clusters, and the second slot stays open for a replacement. This is the recommended practice for a tunnel that spans several clusters.

| Arrangement | CAs on the tunnel | Room for a CA replacement |
| --- | --- | --- |
| Two installs, each with a setup token | 2 | No |
| Two clusters sharing your own CA, and no other CA | 1 | Yes |

Sharing has one consequence to remember when you retire a cluster. Revoking a CA makes requests fail immediately on any install that still uses it, until an Owner adds it again or you replace it. Leave a shared CA in place for as long as a remaining cluster depends on it.